Working from a phone remains possible after Dispatch was retired from Claude Cowork. In its December 11, 2026 changelog entry, Anthropic points former Dispatch users to two replacements for that purpose, available on eligible plans: one is Projects, which is in beta, and the other is Claude Cowork running in the cloud.